**Claude's smart, so shouldn't it just work out what I mean? I tend to drop hints and let it fill in the rest.**

Hints leave Claude guessing, and you get better results by giving direction. The key takeaway in the Claude Academy course "Claude with Amazon Bedrock" is that Claude responds best when treated like a capable assistant who needs clear direction, not like someone who has to guess what you want.

In practice, start the prompt with a direct action verb such as "Write," "Create," or "Generate," and be specific about the task. For instance, say "Identify three countries that use geothermal energy. Include generation stats for each." instead of mentioning that geothermal energy sounds neat and asking who uses it.